Someone who wants to package a procedure for Claude can begin with a description of what they want. Anthropic says that from this description Claude produces the folder structure, takes care of formatting the instruction file named SKILL.md, and bundles the resources that the person has. What comes out of the process is an Agent Skill, a reusable capability built from files and folders.